**Five mistaken beliefs about computer use on Claude Platform**

Computer use gives Claude a desktop to operate by screenshot, mouse and keyboard. Its current form is the computer toolset, `computer_toolset_20260801`, whose actions are called member tools. Each belief below sounds plausible and is wrong.

**"Every action must be answered with a fresh screenshot."** Only two members, `screenshot` and `zoom`, need an image in their `tool_result`. After `left_click`, `type` or any other member, `OK` is a sufficient answer.

**"After a zoom, coordinates refer to the zoomed image."** They don't. Coordinates remain in the pixel space of the full screenshots the application returns, before and after a `zoom`. Those screenshots must already fit the model's image limits at the moment they are sent.

**"Anthropic runs the desktop and keeps the screenshots."** Anthropic handles screenshots and action requests in real time, but it neither hosts the environment nor retains the data. The application provides the desktop and executes the actions.

**"Declaring the old and new forms together is a safe fallback."** The earlier `computer_20251124` tool, which uses beta `computer-use-2025-11-24`, `name: "computer"` and display dimensions, continues to work on the models and platforms that offer it. It cannot share a request with the toolset, so each request declares one form or the other.

**"If `computer_20250124` fails on one platform, another will take it."** For Claude Sonnet 5.5, Claude Fable 5.2 and Claude Mythos 5.2, no platform accepts that tool at all. Amazon Bedrock's remaining allowance for those models covers `computer_20251124`, which is a different version.